To keep notes between sessions, a fitness coaching agent runs a script that writes to a memory store through the Claude API. The agent uses Claude Managed Agents (beta, header `managed-agents-2026-04-01`), and the script runs in a cloud sandbox with `limited` networking. The write returns 403.

Two messages cover memory store, memory and memory version requests, and the opening words show which case applies. If another organization owns the API key, the message starts with:

```
This credential's organization is not allowed from this sandbox or network.
```

Other requests of these kinds that make a change get a message starting with:

```
Requests sent from a sandbox with restricted network access are not allowed to create, change or delete memory stores or memories.
```

Either way, the developer should move the call out of the sandbox.